The CDK stack in anthropics/riv2025-long-horizon-coding-agent-demo, an archived demo repository, accepts six configuration options through the `-c` flag. `projectName` is the project name prefix and defaults to `claude-code`. `environment` defaults to `dev` and can be dev, staging or prod. `cpu` defaults to `2048` units, where 1024 units equal 1 vCPU. `memory` defaults to `8192` MB. `useFargateSpot` selects Spot instances and defaults to `false`. `logRetentionDays` sets CloudWatch log retention and defaults to `7`.

```bash
cdk deploy -c projectName=my-agent -c environment=prod
```